The Claude Desktop app is how Claude reaches a user's local files during a Claude Cowork task started from that app. Claude reads those files through the app while the app is open. Websites are handled by a separate route: Claude connects to them through Claude in Chrome. In a revenue analysis, for example, PowerPoint decks come in through the Desktop app, and economic data from a site like FRED comes in through Claude in Chrome.